Three engineers run a recipe-suggestion app on the Claude API, using a Claude Console organization that has no parent organization above it. After a puzzling settings change, they want a programmatic record of administrative actions. One of them read that a "primary owner" has to switch this on and wonders whom to ask.

The record they want comes through the Compliance API. The primary-owner rule describes Claude Enterprise, where that person enables the API for all linked organizations together. Their setup is a standalone Claude Console organization, meaning one without a parent, and the rule there is different: an organization admin enables the Compliance API, provided the organization is eligible. Whichever engineer holds the organization admin role is the one to do it. Other kinds of organization, including those with Enterprise Frontier Safeguards, should consult the Compliance API setup instructions.